**Choosing the next team for Claude Enterprise**

When several teams are waiting for Claude, the ones to serve first have use cases that fit well and people willing to act as champions (early adopters who encourage their colleagues). A short needs assessment finds the team's high-value workflows. Seats are provisioned, with Claude Code included if the team is made up of developers, and onboarding is tailored to the group. One local champion is named to push adoption and spread word of early wins. Anthropic calls this routine Expanding Across Teams, a step in Phase 4 (Scaling Adoption) of a Claude Enterprise deployment.